A logistics company on Claude Enterprise has four plugins on its Owner's desk, and Devon wants something different for each. One shouldn't be shown to staff, one suits only a few curious analysts, one should already be in place for all employees, and the last is mandatory.

Plugin availability covers these cases. In **Organization settings > Plugins & skills**, an Owner of a Claude Team or Enterprise organization gives each plugin one of four availability options for members in claude.ai and Cowork:

- hidden
- available for members to install
- installed for everyone
- required

Devon opens the **Inventory** tab, or the **Plugins** page if his settings show a **Library** group, and assigns the four options in that order. Availability is chosen per plugin, so each one gets its own setting. Someone whose Enterprise role only views libraries doesn't see the availability settings.